# Troubleshooting Claude Python SDK spans: open, UNSET, ERROR or missing

These entries apply to the OpenTelemetry spans that the Claude Python SDK emits in your process. A span is one timed step with a status. The feature is in beta, and span names and attributes can change between versions.

**A streamed `anthropic.messages.create` span stays open.** Your code stopped reading the stream and never closed it. Read inside a `with` block, which closes the stream on exit:

```python
with client.messages.stream(
    model="claude-sonnet-5-5",
    max_tokens=2000,
    messages=[{"role": "user", "content": "Write a haiku about distributed tracing."}],
) as stream:
    for text in stream.text_stream:
        print(text, end="", flush=True)
        break  # leaving early still closes the stream
```

**A stream span shows UNSET where you expected OK.** Closing a stream before its end produces that status. Backends treat UNSET as success.

**You abandoned a tool loop and need its span to end.** The span `anthropic.messages.tool_runner` covers the loop started by `client.beta.messages.tool_runner()`, the helper that alternates between Claude and your tools. For a runner that you have stopped and will not resume, call `runner.close()`, and the span ends with it.

**An `anthropic.custom_tool_use <name>` span is ERROR, yet more requests follow it.** The function raised an exception. The SDK marks the tool's span with status ERROR and `error.type=tool_error`, then carries on with the loop, using the error text as the tool result. To count tool failures, filter on `error.type=tool_error`.

**A tool calls an external API, but nothing appears beneath its span.** Check whether HTTP client instrumentation is installed in the process. Once it is, an HTTP call made from a tool that the runner executes is recorded as a separate span under that tool's span.